A freelance developer maintains a board-game rules helper on Claude Fable 5.2. Its storage layer skips any content block with no visible text, and the freelancer reruns the client's saved chats under a personal account to try prompt ideas.

Both habits need to change. Claude Fable 5.2 returns `thinking` blocks, which hold its reasoning, and each one should be passed back unchanged on every turn, empty ones included. The storage layer therefore has to save and resend them exactly as received.

The account matters too. The API drops Claude Fable 5.2 thinking blocks that another account produced, so a replay under the freelancer's unrelated account runs without the earlier reasoning and doesn't mirror production. Each stored conversation should be replayed through the account that produced it, here the client's, or through an account linked to that one.